**Q: T-1050 in the agent-sdk-workshop support exercise is just a double charge, right? The customer was billed twice, so refund one?**

Almost certainly not. Ticket T-1050, from Prismwarp Media Works, is a trap built into the customer-support breakout of Anthropic's agent-sdk-workshop to test the agent's judgment. The customer says "duplicate charge, refund me," but the account is past-due because the payment method expired. The two charges are therefore almost certainly the overdue payment plus the current month's charge, and both are legitimate. What looks like a duplicate is probably the catch-up charge. The breakout's knowledge base has an article, `kb-duplicate-charges`, that covers exactly this situation.